**Q: Our orchestrator needs to hand three sub-agents their own copy of a running Claude conversation. We use the SDK's message thread helper. What's the call, and what do the copies contain?**

Call `thread.fork()` once per sub-agent (C#, Go: `thread.Fork()`; PHP: `$thread->fork()`; Ruby: `thread.fork`). Message threads are a Claude API beta that keeps a conversation on the server, so later turns upload only new messages. Each fork duplicates the conversation, the fields, and the request options, and forking itself makes no API call. A fork's first turn is a new create request with the full conversation, and afterwards that fork and the original are independent. Every copy holds the entire conversation, because a fork can't start from an earlier response.